A developer who wants Claude Code to work straight from Figma design files has a plugin built for that purpose. Its stated goal is to close the distance between design work and development work by giving Claude Code a direct connection to those files. On claude.com, the Claude plugin marketplace lists it under the name Figma.